**I'm porting a bash script that clones a repo, downloads a zip, edits YAML and applies a patch. Anything missing in a Managed Agents cloud sandbox?**

Every step you describe has its tool pre-installed in a Claude Managed Agents (beta) `cloud` sandbox. Cloning uses `git`; downloads can use `curl` or `wget`; archives are handled by `tar`, `zip` and `unzip`; `yq` processes YAML and `jq` processes JSON; `diff` and `patch` cover file comparison.

Beyond your script's needs, the sandbox also has `sed`, `awk` and `grep` for text streams, ripgrep (run as `rg`) for fast file search, `tmux` as a terminal multiplexer, and the editors `vim` and `nano`.

Run the same script in a self-hosted sandbox and it depends on your worker providing these commands.